**Reading a session's threads with a gcloud access token**

The output of `gcloud auth application-default print-access-token` serves as the bearer credential when a Managed Agents session's threads are requested through Google Cloud (Anthropic managed). Project and workspace are identified in the URL path, and two headers state the API version and the beta.

```bash
curl https://claude.googleapis.com/v1/projects/$ANTHROPIC_GOOGLE_CLOUD_PROJECT/locations/global/workspaces/$ANTHROPIC_GOOGLE_CLOUD_WORKSPACE_ID/invoke/v1/sessions/$SESSION_ID/threads \
    -H "Authorization: Bearer $(gcloud auth application-default print-access-token)" \
    -H 'anthropic-version: 2026-10-21' \
    -H 'anthropic-beta: managed-agents-2026-04-01'
```

This command invokes the beta endpoint named List Session Threads.